Claude sometimes shows a user a list of website origins declared for an MCP App view and asks the user to allow them. Until the user allows an origin in a conversation, that website doesn't load in the view's `<iframe>`. This request is how embedded sites work for custom connectors, those added to Claude by URL. It applies where the feature is available, which is a limited set of organizations and not every conversation.